**Q: We demoed our Claude Managed Agents prototype using a shell script around `ant`, and it went well. Can we ship that same script as the backend?**

Move it to the Anthropic SDK instead. The stream-and-send shell loop opens `ant beta:sessions:events stream`, posts a message with `ant beta:sessions:events send`, and reads until the session goes idle or terminates. That suits interactive exploration and demos of these beta sessions.

Application code belongs in the SDK when it has to react to `agent.tool_use` or `agent.custom_tool_use` events, reconnect after the stream drops, or deduplicate streamed events against `events.list`. The shell loop also quits at the first `session.status_idle`, even when the session is waiting for an approval.

Both routes call the same API. The usual split keeps `ant` for the control plane (agents, environments) and the SDK for sessions and events, through calls like `sessions.create()`, `events.stream()` and `events.send()`.